`healthy`, found under `status` on an Admin API External Storage record, reports whether a customer-owned bucket for Enterprise Frontier Safeguards (EFS, beta) passed its latest check. It applies when the status is `available` or `active`. The Claude Console displays a `false` value as **Failed last check**. A `true` value is weaker news, because it can persist after the bucket has stopped working. Watching for new objects under `slab/` is the way to notice such a failure.